**One continuation per response in a Claude Messages API Thread**

Every response in a Claude Messages API Thread accepts a single continuation. Suppose a request has used a response's `id` as its `previous_message_id` and continued the conversation from it. A later request that puts the same `id` in `previous_message_id` is rejected with status 400, because that response has been continued before. The way forward is to find the Thread's most recent response and send its `id` instead. The API labels this rejection with the error code `thread_already_continued`.